The lawyer coordinating a deal's closing wants to know whether the bulk contract review created new work, without reading through every clause count. The last lines of the summary template in the ai-tool-handoff skill give that answer. This skill belongs to the corporate-legal plugin in Anthropic's claude-for-legal repository, and it manages the handoff of clause extraction to Luminance or Kira and checks what comes back. Its summary template finishes with two totals:

```markdown
**→ [N] findings added to diligence issues**
**→ [N] consents added to closing checklist**
```

The first line states how many findings were added to the diligence issues. The second states how many consents were added to the closing checklist. Both appear directly below the Results table, so the coordinator can go to the bottom of the summary for each document category and read the two numbers.